Priya has just finished a small weather server in Ruby by following the server quickstart, and she wants to ask it questions in plain English without writing a chat program from scratch. The Ruby client from the Model Context Protocol (MCP) "Build an MCP client" tutorial does this job. It is a command-line chatbot, powered by Claude, that connects to an MCP server. The client needs one argument when it starts, the path to the server script:

```bash
bundle exec ruby client.rb /path/to/weather-server-ruby/weather.rb
```

Priya replaces `/path/to/` with the folder where her copy of the weather server lives. The same pattern works for Python (`.py`) and Node.js (`.js`) servers. If she runs `client.rb` with no argument, it prints `Usage: ruby client.rb <path_to_server_script>` and exits.